Ten minutes of clicking through the Claude Console have not shown a language-learning app's backend developer where to register his company's Google Cloud KMS key. He found the Data retention page, but it shows no list of keys.

He is looking for the home of customer-managed encryption keys (CMEK), the feature that lets Anthropic protect data with a key the customer controls. On Claude Platform, these keys are managed in the **Encryption keys** section of the Data retention page:

```text
https://platform.claude.com/data-controls/retention#encryption-keys
```

When the section isn't there, the fix is to open the dropdown menu at the top of the page and select **Organization**. From that section he can click **Add key** and later **Verify**. Setup requires that he is an Organization Admin and that CMEK is turned on for his organization.